**I'm new to memory stores. When I retrieve a single item I see its text, but when I list versions every `content` is null. What am I doing wrong?**

Nothing is broken; the two calls have different defaults. On the Claude API's beta memory store endpoints, the `view` parameter determines whether a returned `memory` or `memory_version` carries its `content`. Retrieve operations default to `full`, while list, create and update operations default to `basic`, which leaves `content` as `null`.

For List Memory Versions, ask for the text explicitly:

```
GET /v1/memory_stores/{memory_store_id}/memory_versions?view=full
```

A list call with `full` returns at most 20 items per page. Versions that record a deletion, and versions that have been redacted, still show `null` content.